**The agent exits before doing any work**

On a new build server, Kwame's code-review bot quits immediately. No reply from the model appears, and he can't tell whether the agent ever got going.

His bot uses the TypeScript Agent SDK, which runs Claude Code underneath. When Claude Code refuses to start because of a known startup failure, it writes a result message with the subtype `error_during_execution` before exiting. From Agent SDK v0.3.274 onward, that result carries `startup_failure_reason`, which states why it refused to start.

```typescript
import { query } from "@anthropic-ai/claude-agent-sdk";

for await (const message of query({ prompt: "Review this change" })) {
  if (message.type === "result" && message.subtype === "error_during_execution") {
    console.error(message.startup_failure_reason, message.errors);
  }
}
```

The field is optional and applies to known startup failures, so Kwame's code should also handle an `error_during_execution` result that lacks it, for example by logging the `errors` array as shown.